Priya maintains an open-source parser, and her contributors use several coding assistants. The team's instructions live in `AGENTS.md`, but someone recently added a `CLAUDE.md`, and Claude Code has since stopped following the shared conventions. She has been copying text between the two files by hand.

By default, Claude Code reads `AGENTS.md` only when no `CLAUDE.md` exists in the working directory or above it. Priya can keep `AGENTS.md` as the single file all tools share by importing it from the `CLAUDE.md` that sits next to it:

```markdown
@AGENTS.md
```

The same import is the fix in two other cases: when the **Project instructions** setting in `/config` is `claude-md`, which reads `CLAUDE.md` files only, and in sessions that can't load `AGENTS.md`, such as Claude Code versions before v2.1.277.